Matching the old setup's average eval score once does not show that a cheaper Claude configuration is as good. A lone run at or slightly beneath that average has as much chance of sitting below baseline quality as of sitting at it, so it is inadmissible as evidence of parity. One measured migration set its bar above the mean for that reason. The bar is chosen and justified before the first round, for instance at the baseline's best repeat, and never read off the mean afterward. It is the pre-registered quality floor.